**Q: Before I wire Claude up to Zoom's MCP server, what kinds of work can it actually do?**

According to the zoom-mcp skill in the Zoom plugin for Claude, Zoom's current Model Context Protocol (MCP) surface is centered on four capabilities:

- semantic meeting search
- meeting asset retrieval
- recording resource retrieval
- Zoom Docs creation from Markdown

Three of the four are about finding and retrieving meeting material, and the fourth creates a Zoom Doc from Markdown text. This describes the current shape of the Zoom MCP server. For the tool names and parameter schemas available when you connect, the skill treats the MCP `tools/list` response as the source of truth.